**How a Claude judge reports on RAG answers**

Scoring a Retrieval Augmented Generation (RAG) pipeline end to end requires deciding whether each answer it produces matches a known good one. The Claude Cookbook's RAG guide (July 2, 2024) gave that job to a judge model, and its recorded run used Claude 3.5 Sonnet. For every question, the judge set the Generated Answer against the Correct Answer, wrote out its reasons, and delivered a verdict of true or false. The reasons went in `<explanation>` tags and the verdict in `<is_correct>` tags, as in this abbreviated rejection:

```
<content>
<explanation>The Generated Answer is incorrect because ...</explanation>
<is_correct>false</is_correct>
</content>
```